**Q: Cloud session diff only shows changes vs. the base branch. Any way to diff against another branch?**

Yes. Use the "Compare against" branch picker in the cloud session's diff view. Claude Code on the web added it in the Claude Code 2.1.274 release of September 17, 2026. Before that, the diff view compared a cloud session's changes only with the base branch; the picker made it possible to diff them against any branch.

For example, if you want to see how the session's work differs from a colleague's feature branch, open the diff view and choose that branch under "Compare against". The diff then shows the session's changes relative to the branch you picked.